**Citation links are defined by the app**

A Claude API citation for a document gives a quote and its location, but it contains no web address. If an app shows a small link beside Claude's words, the app chooses what that link opens. One option is to open the document at the quoted sentence. The start and end numbers in the citation say where that is: `start_char_index` and `end_char_index` for plain text, or `start_page_number` and `end_page_number` for a PDF.